**Our agent used an OAuth-protected MCP server happily for a while, then lost access. We only allowlisted the MCP host itself on self-hosted Claude Managed Agents. Related?**

Probably, if the OAuth token endpoint has a different hostname. Your self-hosted Claude Managed Agents server needs that endpoint's exact hostname in `mcp.allowed_hostnames`. Without it, the server can't refresh the access token stored in the `mcp_oauth` vault credential, and the agent loses access to the Model Context Protocol (MCP) server when the token expires.

Supposing the token endpoint is at `auth.example.com`, list both hosts in the settings file and apply the change:

```yaml
mcp:
  allowed_hostnames:
    - mcp.example.com
    - auth.example.com
```

An entry doesn't cover subdomains, so a parent domain won't do.